A product manager for a virtual events platform has forty complaints about live sessions in a spreadsheet, each worded differently. She wants a small set of categories before handing them to engineers. The sessions run on Zoom's Video SDK.

The Zoom plugin, a partner-built Claude plugin, has a Video SDK triage intake whose fourth step sorts problems into five symptom buckets:

- join fails
- video not rendering, or a black self-view
- audio not starting, or audio route changes
- screen share issues
- performance, latency or freezing

She can add one column and assign a bucket to each row. An attendee who never got in goes under join fails. A speaker whose slides did not appear while sharing goes under screen share issues, and a stream that kept stalling goes under performance, latency or freezing.